Refusal fallbacks are an opt-in Claude API feature for Claude Fable 5.2 (`claude-fable-5-2`). With server-side fallbacks enabled, a request that Claude Fable 5.2 declines on policy grounds is re-served by a fallback model inside the same call. Without fallbacks, the refused request simply stops. The server-side form is a beta, used in the Go SDK through `client.Beta.Messages.New`, and is documented only for the Claude API and Claude Models on Google Cloud (Anthropic managed).